**Q: Our platform team standardized on Azure, and I assumed self-hosted Claude Managed Agents only integrates with AWS for storing credentials. Do we need an AWS account just for that?**

No AWS account is needed for this. A self-hosted Claude Managed Agents server can keep vault credentials in Azure Key Vault, which is one of four supported secret managers:

- AWS Secrets Manager
- Google Cloud Secret Manager
- HashiCorp Vault
- Azure Key Vault

An Azure shop can choose Azure Key Vault, and a team on Google Cloud can choose Google Cloud Secret Manager. In each case, the server keeps the vault credentials that your agents use in that secret manager.